Losing access to the email address behind a Claude account, and being unable to log in as a result, does not leave a Pro or Max subscription stuck. Write from an address that still works for you, put the lost address on cc, and state that the subscription tied to the copied address should be cancelled. Send this to the Support team, which needs that confirmation in order to assist.